Where Claude Code doesn't fetch feature flags, such as on clouds or with telemetry turned off, a message that arrives mid-turn through the SDK or `claude -p` counts as coming from the user. Version 2.1.332 introduced this on November 25, 2026, for Opus 4.8 and later models. A developer whose program only passes along text from elsewhere should label that relayed text with `isSynthetic: true`.